**I went looking through Anthropic's SDK for a function that turns my AWS credentials into a temporary key for Claude Platform on AWS and came up empty. Where is it, and which header does the result go in?**

The token generators are separate libraries published by AWS. They cover three languages, each in its own GitHub repository:

- JavaScript: `aws/token-generator-for-aws-external-anthropic-js`
- Python: `aws/token-generator-for-aws-external-anthropic-python`
- Java: `aws/token-generator-for-aws-external-anthropic-java`

All three work the same way. The library picks up your AWS credentials through the standard provider chain and returns a time-limited token, known as a short-term API key. You send that token to Claude Platform on AWS as `Authorization: Bearer <token>`. Installation steps and the full set of configuration options are in each repository's README.